Priya runs a support chatbot that answers from her company's help articles. After every change she skims ten replies and decides whether they feel better, which tells her little.

The Claude Cookbook's Retrieval Augmented Generation (RAG) guide, published July 2, 2024, shows a measurable alternative called end-to-end evaluation. A judge model compares each Generated Answer with a reference Correct Answer across 100 questions. For every question it returns its reasoning and a verdict of `true` or `false` in this shape:

```
<content>
<explanation>The Generated Answer is correct. ...</explanation>
<is_correct>true</is_correct>
</content>
```

Priya can count the `true` verdicts to get accuracy and read the explanations to understand failures. The recorded run used Claude 3 Haiku for generation and Claude 3.5 Sonnet as judge, so current models will give different numbers. A full run takes a while and may hit rate limits, depending on usage tier.